**/draft-content: what can it write?**

/draft-content is a skill in Claude's Marketing plugin, and it drafts six kinds of content:

- blog posts
- social media
- email newsletters
- landing pages
- press releases
- case studies

Its drafts come with channel-specific formatting, meaning the format fits the channel where the piece will appear, and with SEO recommendations. The skill is already structured to write from a brief and hold a voice guide, so it suits a Claude Cowork working folder that contains your campaign brief and brand guidelines. If an admin manages your plugins, the Marketing plugin may not be available yet.